`SpendLimitIncreaseRequestResolution` is a Claude API type that describes how a spend limit increase request was resolved. It is a union with two members, `SpendLimitIncreaseRequestDecisionResolution` and `SpendLimitIncreaseRequestAutoApprovalResolution`, so any resolution value has one of those two forms. The definition in the API reference reads:

```
SpendLimitIncreaseRequestResolution = SpendLimitIncreaseRequestDecisionResolution or SpendLimitIncreaseRequestAutoApprovalResolution
```